A sales engineer is preparing one slide that summarizes what Anthropic promises about client data in his company's Claude-based analytics tool. He wants the promises stated accurately, with nothing added.

Anthropic lists three guarantees for Enterprise Frontier Safeguards (EFS), an arrangement in which the building company or its customer, called the storage owner, brings the storage for inputs and outputs.

The first is zero data retention: neither Anthropic nor the cloud provider retains the customers' data. The second is no human review by Anthropic or the cloud provider: only automated safety monitoring, which looks for patterns of misuse across many requests, and the storage owner access stored inputs and outputs. The third is no training on the data: inputs and outputs are used only for automated safety monitoring, never for model or classifier training. These apply where both company and customer are eligible.